A skill, as defined in Anthropic's "The Complete Guide to Building Skills for Claude", is a set of instructions that teaches Claude how to handle specific tasks or workflows. The guide describes its packaging as a simple folder. The definition has three parts: the content is instructions, the container is a folder, and the purpose is to teach Claude the handling of a particular task or workflow.